The `resources` argument of `client.beta.sessions.create` (Anthropic Python SDK, Claude Managed Agents beta) is where a GitHub repository gets mounted. An entry of type `github_repository` makes the session load the skills in that repository's root `.claude/skills` directory at start. In this example, `client`, `agent` and `environment` already exist:

```python
session = client.beta.sessions.create(
    agent=agent.id,
    environment_id=environment.id,
    resources=[
        {
            "type": "github_repository",
            "url": "https://github.com/org/repo",
            "mount_path": "/workspace/repo",
            "authorization_token": "ghp_your_github_token",
        },
    ],
)
```

The mount works in cloud sandboxes only. Skills load without review, so use a repository you trust.